**Q: I've built up projects and skills in Claude Cowork, and I use Claude Code daily. Can I run either of them through a spoken back-and-forth?**

No. Voice mode, the beta feature in which you speak to Claude and Claude speaks back, is not available in Claude Cowork or Claude Code. Both do offer dictation, which converts your speech to text so you can enter prompts by talking.

One consequence matters for your setup: Claude voice mode cannot reference the projects and skills you have set up in Cowork. If you start a voice conversation in a chat on Claude Mobile, Claude Desktop, or the web, it won't be able to draw on that Cowork material.